**Porting a Claude structured outputs service to Java. The old SDK helper tolerated constraints like `maximum`, so Java will too, right?**

Don't count on it. Most Claude SDK helpers tolerate those constraints because they transform the schema: they strip unsupported keywords such as `minimum`, `maximum`, `minLength` and `maxLength` and add them to field descriptions before sending. The Claude Java SDK has no such transformation step.

What Java has is local schema validation, a check that `outputConfig(Class<T>)` runs on the schema derived from your class without sending a request. When that schema contains an unsupported constraint, the check rejects it rather than rewriting it. A schema that passed through another SDK's helper only because of the transformation can therefore be rejected in Java.